**Opening Claude for Outlook where another Claude account left data**

Suppose an earlier Claude account left conversations or writing style data in Claude for Outlook, and you open the add-in with a different account. You can back out with nothing removed, or proceed by permanently erasing the earlier account's data. Proceeding may also alter your own Writing style and Instructions fields, which are common to everyone using that storage. The option that only signs you out is "Use another account", and the option that removes the data is "Delete and continue".